`client.beta.sessions.events.send` belongs inside the open stream's `with` block when Python code starts work in a Claude Managed Agents session (beta). The order is stream first, send second. Because a stream carries only events emitted after it opens, this nesting avoids a race condition between the session's first events and the connection that should receive them.

```python
with client.beta.sessions.events.stream(session.id) as stream:
    client.beta.sessions.events.send(
        session.id,
        events=[
            {
                "type": "user.message",
                "content": [{"type": "text", "text": "Summarize the repo README"}],
            },
        ],
    )
```